**I enabled a Claude Code plugin at project scope and committed the settings. I figured my teammates would get it just by pulling, but they don't have it. Did I miss something?**

Your part was right, but pulling isn't enough. Project scope enables a plugin for everyone who works in the repository through the committed `.claude/settings.json`. Each collaborator still has to install the plugin on their own machine.

Being enabled in settings is only one of the layers a plugin needs. It must also be on disk in `~/.claude/plugins/`, where Claude Code keeps what it has fetched and installed, and it must be loaded in the session, which happens at startup or when plugins are reloaded. Ask each teammate to install it.